**Why chats can vanish from a new-version Claude project**

Chats that came over to a project on the beta new version of Claude projects disappear from it if the user deletes the project they originally belonged to, and the deletion is permanent. A user tidying up might assume the older copy is no longer needed once they've switched, but the safe action is to leave the original project in place regardless of which one they use.